A plugin author is building a Claude Code status display that shows the current mode and session details. She asks whether it will break at companies that lock Claude Code down.

Reading still works; intercepting does not. The sec-default mod continues `session.info`, `session.redact`, and `state.get` of a value under `engine` past the user tier, where a person's plugins run. No user hook can then rewrite what a caller reads of the session, `dataRules` included, see a text handed in for masking, or change what masking returns. Nor can one rewrite the engine's mode, rules or other values. Her plugin may still call `session.info` and `session.redact` and still read the engine's values. State values that belong to the plugin itself pass normally.